# Decision Guide: Daloopa or Morningstar for Market Research in Claude for Financial Services

Connectors are the integrations through which Claude for Financial Services reaches financial data providers directly. Two of them, Daloopa and Morningstar, let you bring data into an analysis without moving from one platform to another. They supply different material, so the choice depends on the question you are asking.

| You need | Connector |
|---|---|
| SEC filings | Daloopa |
| Financial statements | Daloopa |
| Operational KPIs (key performance indicators) | Daloopa |
| Investment research | Morningstar |
| Fair value estimates | Morningstar |
| Economic moat ratings | Morningstar |
| Proprietary analytical metrics | Morningstar |

**Choose Daloopa when the question concerns a company's financial and operating data.** It provides financial data from 3,500+ public companies. A comparison of financial statements or operational KPIs across several public companies starts here.

**Choose Morningstar when you want research and ratings.** A request for a company's fair value estimate, or for its economic moat rating (an assessment of competitive advantage), belongs with this Connector.

**Consider both for market research.** Claude for Financial Services compiles sector trends, competitive analysis and company comparisons from integrated data sources. It also helps synthesize earnings calls, SEC filings and research reports into a comprehensive market view. An analyst studying one sector might take filings and KPIs from Daloopa, add investment research and moat ratings from Morningstar, and ask Claude to combine the two sets into a single company comparison.